**agents-md and an organization's prepended plugin**

The agents-md plugin, which adds `AGENTS.md` files to Claude Code's instructions, works through `prompt.context`, the event that hands hooks the list of instruction files to change. It does not have final authority over that list. If an organization has a prepended plugin on the same `prompt.context` event, that plugin sits above agents-md and has the last word on which files are used.